Rather than judging tokens on its own, the tool server at a self-storage company calls back to the login server to ask whether each token is still good.

That pattern is token introspection, and it adds two items to a Keycloak realm that accepts workload authorization grants from self-hosted Claude Managed Agents.

First, the administrator adds a second client, separate from the deployment's client, with **Client authentication** on and **Standard Token Exchange** off.

Second, every client scope for the MCP server gets another **Audience** mapper on its **Mappers** tab, with the introspection client in **Included Client Audience**. The first **Audience** mapper, which holds the MCP server's URL in **Included Custom Audience**, remains.

A realm whose MCP server doesn't introspect tokens needs neither the second client nor the second mapper.